A developer building a PHP voice-over script editor streams Claude's drafts to writers. If text begins to flow and then goes quiet, he wants the call to fail much sooner so that the writer can try again.

The Anthropic PHP SDK has a limit for this case: once a stream has started, it fails by default after 5 minutes without data. The `streamIdleTimeout` request option, given in seconds, changes that limit. It is set the same way as the `timeout` option, through `RequestOptions::with(...)` on the client or per request. At client level it looks like this:

```php
use Anthropic\RequestOptions;

$client = new Client(requestOptions: RequestOptions::with(streamIdleTimeout: 30));
```

The 30 seconds are his own choice for the editor. This idle limit is distinct from the 10-minute default timeout for non-streaming requests, which `timeout` configures.